Instructions and an environment can reach a Slack channel from another channel, ahead of the workspace, in one Claude Tag case. It happens when a channel was started from a parent channel, and that parent is public and belongs to the same workspace. The parent then sits between the newer channel and the workspace in the inheritance order. It contributes nothing else, so `model`, `enabled`, `guest_policy` and `reply_mode` don't come from it. The Claude Tag API, in beta for Claude Enterprise organizations, calls a channel started this way a code channel.